**Why a transactional lawyer should not be shown litigation skills**

A transactional lawyer should not be offered litigation skills, and no one should be offered a skill they already have installed. Those two conditions, fit with the practice profile and absence from the installed list, sit alongside a third: the keywords describing what the user was just doing must overlap with the registry skill's description. Together they define how community skills are matched to a task by related-skills-surfacer, part of the legal-builder-hub plugin in Anthropic's claude-for-legal GitHub repository.